**I typed `/goal stop` out of habit instead of `/goal clear`. Did that work, or did I just set a goal called "stop"?**

It worked as a clear. The `/goal` command in Claude Code sets a completion condition that Claude keeps working toward, and its `clear` argument removes that goal. Five words act as aliases for `clear`: `stop`, `off`, `reset`, `none`, and `cancel`. These lines are therefore equivalent:

```text
/goal clear
/goal stop
/goal cancel
```

One other command has the same effect on the goal. Running `/clear`, which starts a new conversation, also removes whatever goal is active. If you want Claude to keep pursuing the same condition in the fresh conversation, set it again with `/goal <condition>`.